Every time Grace's colleagues want Claude to file an expense, they paste the same block of steps from a shared note. She wants those steps to ship with the add-on her team is building.

A skill inside a Claude plugin does this: it tells Claude when and how to do a task. It lives at `skills/<skill-name>/SKILL.md`, with `name` and `description` frontmatter between `---` lines and the instructions below. Grace creates `skills/file-expense/SKILL.md`:

```markdown
---
name: file-expense
description: File an expense report. Use when the user mentions a receipt, reimbursement, or expense.
---

1. Ask for the receipt if the user hasn't attached one, and read the amount, date, merchant, and currency from it.
2. Call the expenses connector's `create_report` tool with those fields.
```

Step 2 calls a tool from her plugin's MCP connector, which references a remote MCP server. If the plugin had no connector, she would leave such tool calls out.